**`ClaudeAgentOptions` for a read-only agent that asks questions (Claude Agent SDK, Python)**

`ClaudeAgentOptions` holds the options for a Python `query` call in the Claude Agent SDK. Its `tools` list restricts what Claude can use, and `can_use_tool` names your callback, which receives Claude's questions. Listing `AskUserQuestion` next to the three read-only tools lets Claude still ask clarifying questions:

```python
async for message in query(
    prompt="Analyze this codebase",
    options=ClaudeAgentOptions(
        tools=["Read", "Glob", "Grep", "AskUserQuestion"],
        can_use_tool=can_use_tool,
    ),
):
    print(message)
```

TypeScript takes the same list under `tools` and spells the callback option `canUseTool`.